The nightly script for a farmers' market app sends vendor descriptions to `claude-haiku-4-5-20251001` in one group and asks for a JSON list of violations. Its developer passes the entire response object from the Claude API to the JSON parser, gets an error, and starts slicing a printed version of it by hand.

The JSON sits in a text block inside `response.content`. With the Python SDK, batch moderation code (several messages assessed in one call) takes the first block whose type is `"text"` and parses that block's text:

```python
response = client.messages.create(
    model="claude-haiku-4-5-20251001",
    max_tokens=2048,
    messages=[{"role": "user", "content": assessment_prompt}],
)
text_block = next(block for block in response.content if block.type == "text")
assessment = json.loads(text_block.text)
```

`assessment["violations"]` then lists the flagged descriptions. The prompt, `assessment_prompt`, should ask for only a JSON object, with no markdown formatting or code fences.